Putting `anthropic-claude-` or `anthropic-console-` in an Identity Provider (IdP) group name makes the group easier to spot, though Claude and Claude Console accept any name. What does matter is coverage: a group per role, a group per seat type unless the plan is single-seat Enterprise, and at least one user, the admin included, in a group bound for the Admin role in Console or the Owner role in Claude. This preparation comes before configuring group mappings.